**Headers for adding a credential to a vault from the shell**

Storing a credential in a Managed Agents vault with curl against `api.anthropic.com` involves a JSON body, an API key, a version and a beta identifier. They travel in these headers:

```text
Content-Type: application/json
anthropic-version: 2026-10-21
anthropic-beta: managed-agents-2026-04-01
Authorization: Bearer $ANTHROPIC_API_KEY
```

The request is a POST to `https://api.anthropic.com/v1/vaults/$VAULT_ID/credentials`, the Claude API's Create a Credential endpoint. Claude Platform on AWS and the Anthropic-managed Google Cloud option use different base URLs and authentication for the same operation.